**We run several internal MCP servers behind one tunnel. How do I tell a managed agent which one to talk to?**

The **Subdomain** field does that. When you add an MCP tunnel (research preview) to an agent for Claude Managed Agents in the Claude Console, selecting the tunnel is followed by two inputs. **Subdomain** is the name that your proxy, the routing component in your network, maps to one particular MCP server, such as the `docs` in `docs.<your-tunnel-domain>`. **Path** is whatever that upstream server expects, for example `/mcp` for FastMCP's `streamable-http` transport. Check your entries against the **Resolves to** line, where the Console shows the exact URL they produce.